Two colleagues at a recruiting agency on a Team plan compare notes. Since this morning, Claude posts Dana's channel updates with no prompt, yet it still checks with Luis before posting his. Neither changed anything today.

The agency added Claude's Microsoft 365 connector before November 9, 2026, so a limit required users to confirm every use of 11 write tools, including posting in a Teams channel. Their admin set that tool to Always allow, which permits use without asking, and the limit has ended for it. When that happens, a member's earlier Always allow choice for the tool can take effect right away, so Claude can stop asking that member. Dana made that choice in the past. Luis never did, and outside "Automatically approve" mode Claude asks everyone else by default until they choose Always allow for the tool.